The head of a small design studio keeps her team's documents in Notion and would like her cash forecast to land there. Her co-founder would rather have it in Canva.

The cash-flow-snapshot skill in Anthropic's small-business plugin follows the owner's stored output preference for its forecast page. With a docx or md preference, the same content arrives as a DOCX or markdown file. With notion, Claude creates a Notion page through the connector at a named destination, never overwriting. With canva, it creates a Canva Doc through the Canva connector: a new design each run, named with the date, with tables turned into lists. If Notion or Canva is not connected, the skill falls back to the visual HTML artifact and says that is why. The XLSX workbook still ships alongside.